Two values sit in a florist marketplace's deployment settings, a key and an ID, and the developer of its order-routing agent is unsure which calls need them.

For a Claude Managed Agents self-hosted worker written in Python and woken by a webhook, the environment key (generated in the Console and stored in `ANTHROPIC_ENVIRONMENT_KEY`) goes to three places: `auth_token` on the client, and `environment_key=` on both the poller and `handle_item`. The ID in `ANTHROPIC_ENVIRONMENT_ID` goes to the poller and to `handle_item` as `environment_id=`.

```python
environment_key = os.environ["ANTHROPIC_ENVIRONMENT_KEY"]
environment_id = os.environ["ANTHROPIC_ENVIRONMENT_ID"]
client = anthropic.AsyncAnthropic(auth_token=environment_key)

async def drain() -> None:
    async for work in client.beta.environments.work.poller(
        environment_id=environment_id,
        environment_key=environment_key,
        block_ms=None,
        reclaim_older_than_ms=2000,
        drain=True,
        auto_stop=False,
    ):
        await client.beta.environments.work.worker(workdir="/workspace").handle_item(
            work_id=work.id,
            environment_id=environment_id,
            session_id=work.data.id,
            environment_key=environment_key,
            work_secret=work.secret,
        )
```

The poller claims items from the environment's work queue, and `handle_item` services each claimed item.